Priority Tier is supported on Claude Opus 4.8 and is not supported on Claude Fable 5.2. The difference matters to any organization that holds a Priority Tier commitment and is moving Messages API traffic from `claude-opus-4-8` to `claude-fable-5-2`. Such an organization has to plan capacity separately for the migration, since requests to Claude Fable 5.2 can't use Priority Tier.